Where does code that classifies tickets with Claude sit within the larger ticket routing system? Integrating it properly calls for decisions about that architecture, and there are two options. The support ticket system can send webhook events that trigger your routing service, or your code can fetch the newest tickets on a schedule and route them as it fetches them. Anthropic's guide to ticket routing calls the webhook option push-based and the scheduled option pull-based.